Selecting the **Enterprise Frontier Safeguards** card in the Claude Console is part of turning on that beta feature for a workspace on Claude Models on Google Cloud (Anthropic managed). When the card can't be selected, whether on the Data retention page or during workspace creation for an organization with Legacy Zero Data Retention (ZDR), first check that your storage bucket passed **Test setup**. If it passed, contact your Anthropic account team.